Omar started his university's move to a shared Claude admin console last week. One faculty's admin is on leave and hasn't responded, and a colleague now suggests swapping a name on the list of proposed administrators.

Two rules of enrollment in Claude centralized management, a beta on Enterprise plans, apply here. Changing the proposed parent admins asks every child organization, meaning each individual Claude organization under the parent, to approve again, so the swap would send the faculties that already agreed back to approve. As for the silent faculty, Omar can remind anyone who hasn't approved yet. If an organization still hasn't approved after seven days, an eligible admin of another organization may be able to approve on its behalf. The last approval enrolls the parent organization, and enrollment can't be undone.